**I log whenever the conversation prefix changes between Claude API requests. Are any of those changes expected, or is each one a bug?**

One kind is expected: compaction. On models with preserved thinking, such as Claude Sonnet 5.5 and Claude Haiku 5.5, a thinking block is bound to its prefix, meaning the `system` prompt, the `tools` and the messages before it. Rewriting that prefix costs the reasoning after the edit or fails the request. Compaction, where a long conversation is replaced by a summary, is the one sanctioned boundary where the prefix legitimately changes. Name those events as compaction in your logs. That way, someone reading the logs can separate them from other changes, such as a re-rendered system prompt or a trimmed tool result.